Each role-and-Connector pairing reported by the beta Claude Connectors API, which only Claude Enterprise organizations can use, is described by two IDs and two access fields. The IDs are `connector_id` (starting `mcpsrv_`) and `rbac_role_id` (starting `rbac_role_`, the same value the RBAC Roles endpoints list). The access fields are `permission` and `granted_via`, and a constant `type` of `connector_rbac_role` labels the object. List Connector RBAC Roles returns these as `BetaConnectorRBACRole` objects inside `data`.